A freelance data consultant has cloned a sample analyst chat app, can't get it running, and asks Claude for help. The project is the assistant-ui × Claude Managed Agents quickstart, and its CLAUDE.md sets an order for requests to set it up, get it working or debug it.

First, Claude is told to invoke the `/claude-api` skill. That skill is the source of truth for every SDK call in `app/api/` and every field in `agents/` and `environments/`. The file says: "Don't guess field names; the beta surface moves."

Second, Claude is told to read `./skill.md` and walk the user through its Setup checklist step by step. When something is off, it should turn to that file's Gotchas and debugging table, which were written for exactly this purpose.